**Choosing a seat tier when inviting through the Admin API**

*I'm building bulk invitations for Claude Enterprise and have two questions. How do I say which seat tier a new person gets? And if we run out of seats mid-run, will the API buy more?*

You can't choose the tier. The create-invite endpoint, `POST /v1/organizations/invites`, accepts no seat or tier parameter. On a plan that draws members from a finite pool of purchased seats, the seat is picked automatically from the lowest tier that still has availability.

Running out doesn't trigger a purchase either. When no seat is free, the request fails with a 400 error. Your bulk job should handle that response. Seats return to the pool when a pending invite is withdrawn or expires, or when a member is removed.